Players of a pub quiz app complain that the hint for a geography question talks about 1980s pop music. The hints were generated by Claude in bulk, and the PHP import assigned them with a running index, assuming the fifth result belonged to the fifth question.

That assumption fails with the Message Batches API, because results arrive in any order. The Claude PHP SDK puts the caller's own ID on every result as `$entry->customID`, and that property is what ties a result to its request. If each request was submitted with the question's key as its `customID`, the import becomes a lookup:

```php
$hints = [];
foreach ($client->messages->batches->resultsStream($batch->id) as $entry) {
    if ($entry->result->type === 'succeeded') {
        $hints[$entry->customID] = $entry->result->message;
    }
}
```

Every hint is now stored under its question's key, whatever position it had in the stream.